Credentials and the repository arrive later than the tool definitions when a GitHub agent is built on Claude Managed Agents (beta). The first step describes what the agent can use, namely the GitHub MCP server and its tools, and carries no authentication. In Python:

```python
agent = client.beta.agents.create(
    name="GitHub Agent",
    model="claude-opus-5-6",
    mcp_servers=[{
        "type": "url",
        "name": "github",
        "url": "https://api.githubcopilot.com/mcp/",
    }],
    tools=[{"type": "mcp_toolset", "mcp_server_name": "github"}],
)
```

The vault for MCP auth (`vault_ids`) and the repo mount (`resources`) are both supplied in the second step, `client.beta.sessions.create`.